A coffee roaster grades supplier samples with an agent-written program that starts one worker per lot. The developer has spent an afternoon hunting through event logs for the score each worker handed back, planning to show it in a table.

That event doesn't exist. In Claude Managed Agents (beta), the program is a workflow, written by the primary thread's agent and run by the server, and each worker is a session thread of the workflow run. No event records the result that a run thread returned to the workflow.

What events do provide is completion. The thread's `session.thread_status_terminated` event, delivered on the primary thread's stream at `/v1/sessions/{session_id}/events/stream`, tells you the thread is done. The roaster's table can mark a worker finished when that event arrives, but it can't fill a "returned score" column from events.